# How to pace Claude JSON output requests across platforms

A request that carries a JSON output schema (Claude structured outputs) passes through a compile step before Claude runs. These steps help a client cope with that step under load.

1. **Budget for compile latency.** Large schemas can delay the start of a response. Expect compilation after every modification, down to the wording of a `description`, and allow for it recurring on an identical schema.

2. **Check whether your requests are in a higher-risk group.** Three kinds of request are more prone to compilation rate limit and overload errors, even when they all share one schema:
   - those sent on Claude Models on Google Cloud (Google managed) or Amazon Bedrock
   - those from an organization that has HIPAA readiness enabled
   - those in a workspace using a customer-managed encryption key

   Lower the sending rate for any of these.

3. **Match error handling to the platform.** An organization that has consumed its share of compile time normally gets a 429 `rate_limit_error` with code `schema_compilation_rate_limit_exceeded`. Claude Models on Google Cloud (Google managed) and Amazon Bedrock return a 529 error for the same situation, so a handler that watches only for the 429 code misses it there. Retry later, or cut the number of different schemas.

4. **Treat 529 `overloaded_error` as temporary.** It can be returned while the API is busy compiling schemas, and the response is to try again later.

5. **Know what batches do for you.** For a request in a batch, the API performs the retries on these errors, and it continues until the batch expires.